Each tool whose availability changes during an Anthropic Python SDK tool runner run should be managed by one mechanism only. With the `inline-tools-2026-09-15` beta there are two: letting the runner send the change for you, or appending the change blocks to the conversation yourself. Pick one per tool and don't combine them. The runner-managed route is `runner.add_tools()` and `runner.remove_tools()`; the manual route is `tool_addition` and `tool_removal` blocks.